An expiration, chosen when a Developer API key is created in the Claude Console, caps how long that key remains usable if it leaks. It can't be changed after creation, so the decision happens up front. IP allowlisting, a beta feature, addresses location instead: once it is turned on, it restricts where a leaked key works. A key that you suspect has already leaked calls for direct action. Disable it or delete it on the Console's API keys page (`platform.claude.com/keys/api-keys`).